The operations manager of a small events company finds that Claude's answers are sensible but generic, because Claude cannot see the plans and records she works from. Connectors are meant for this gap. A connector links Claude to an app or service, and Anthropic introduced a directory of them on July 14, 2025. According to Anthropic, connectors let Claude access the same tools, data, and context that the user has. Anthropic described the result as turning Claude "from a helpful assistant into an informed AI collaborator" that gives more relevant responses and can work directly in the user's tools. She would go to claude.ai/directory and click "Connect" on a tool she uses, after which Claude gains access to her work context.